Hana has a small script that sends a single plain-text request through `query()` in the Claude Agent SDK for Python. She wants her own code to approve or deny each tool call, and she had assumed she would have to rebuild the script around `ClaudeSDKClient` to do that.

Since version 0.2.140 the rewrite is unnecessary. That release made the `can_use_tool` permission callback, the function that decides on permission requests for tool calls, work with `query()` and with string prompts, where it had previously been tied to `ClaudeSDKClient`. To make this possible, the SDK keeps stdin open so that the CLI can send its permission requests over the control protocol, the channel those requests travel on. Hana upgrades to 0.2.140 or later, supplies her `can_use_tool` callback, and keeps passing her prompt to `query()` as an ordinary string.